While tidying her Claude Code setup, Ingrid tries to switch off two plugins she never uses directly, and both attempts are refused:

```bash
claude plugin disable shared-utils
claude plugin disable house-style@synced
```

The shell command `claude plugin disable` fails for a plugin that is still required, and there are two ways to be required. In the first, another enabled plugin depends on it. The command then names the dependents to disable first, so Ingrid can turn those off and rerun the command for `shared-utils`, if she is willing to go without them.

In the second, her organization requires the plugin as a synced plugin, one that comes from claude.ai and is addressed as `<name>@synced`. The command fails and saves nothing, so `house-style` stays as it was. As with other `claude plugin` failures, the exit code is `1`.